REVIEW.md in anthropics/anthropic-cli names several patterns in the `ant` CLI that reviewers do not report. One is a credential value printed by this command:

```sh
ant auth print-credentials
```

Another is a flag read on the command that declares it, such as `--workspace-id` on `ant auth login`. Also unreported are `net/http` requests to the OAuth token endpoint through `config.NewTokenHTTPClient()`, and `os.Exit` after a failed credential step in `getDefaultRequestOptions`, whose signature has no error to return.